**The second redirect URI for Claude Code in the terminal**

A second redirect URI is needed in some Workforce Identity deployments of Claude Desktop on 3P with Google Cloud's Agent Platform (formerly Vertex AI). It applies when the configuration is managed from the Enterprise Admin Console and developers sign in to the organization from Claude Code in the terminal; add it before they use Claude Code 2.1.345 or later. When `inferenceVertexWorkforceAuthFlow` is `broker`, developers keep using their own Google Cloud credentials in the terminal, and the second URI is needed only if you allow browser sign-in.